After an afternoon of working through company figures with Claude, Daniel, a corporate finance manager, usually pastes the chat answers into slides and documents himself. The reformatting takes longer than the thinking did.

He can hand that step to Claude. In the Create phase, the last stage of the Retrieve, Analyze, Create workflow for financial analysis, Claude generates professional deliverables. These include investment memos, presentations, financial models and interactive dashboards. The purpose of the phase is to package the analysis into formats suitable for decision-making and communication.

Once the data has been retrieved and analyzed, Daniel tells Claude which deliverable he needs and what it should contain. He might request a memo formatted as a Word document for a committee, or a PowerPoint presentation for a meeting where several companies are compared.